Priyanka sketched a panel for her support-automation console with five buttons for the threads inside an agent session: view, list, new, edit and remove. Before wiring them up she needs to know which ones the SDK backs.

The Anthropic Python SDK exposes the threads of a Managed Agents session through the beta resource `client.beta.sessions.threads`, under `/v1/sessions/{session_id}/threads`. It offers three methods, all working with `BetaManagedAgentsSessionThread` objects.

```python
threads = client.beta.sessions.threads.list(session_id, **params)
thread = client.beta.sessions.threads.retrieve(thread_id, session_id=session_id)
thread = client.beta.sessions.threads.archive(thread_id, session_id=session_id)
```

Here `client` is the SDK client and `params` stands for request parameters. View and list are covered by `retrieve` and `list`. The resource lists no create, update or delete method, so her new, edit and remove buttons have nothing to call there; an archive button does.